Restarting is costly for a developer whose Ruby notebook session holds hours of loaded weather data. She signed in with `ant auth login`, and whenever Claude API calls hit an authentication error, she has been killing the session and signing in from scratch.

The Anthropic Ruby SDK doesn't renew the access token stored by that sign-in, but one command in another terminal does:

```bash
ant auth print-credentials --access-token > /dev/null
```

If the token has already expired, or will expire within 2 minutes, the command renews it and saves the replacement. The `> /dev/null` redirect matters because it keeps the token out of her terminal and logs.

No restart is needed, since the SDK picks up the new token on its next request. Signing in again with `ant auth login` is the fallback for when the command warns that it couldn't renew the token.